To keep character names consistent, a subtitle translation pipeline sends Claude the same series glossary and a long set of sample translations with every line of dialogue. Only the line to translate changes, and the developer would like the repeated material to be reused between calls.

Prompt caching on the Claude API suits this shape, a shared prefix with a varying suffix. The preamble may be few-shot examples, retrieved documents or instructions. Split the user message into two text blocks, put the `cache_control` breakpoint at the end of the shared portion, and leave the changing part unmarked:

```json
"messages": [{"role": "user", "content": [
  {"type": "text", "text": "<shared context>", "cache_control": {"type": "ephemeral"}},
  {"type": "text", "text": "<varying question>"}
]}]
```

The glossary and samples fill the first block; each dialogue line fills the second. Marking the end of the whole prompt instead would write a separate cache entry per request that is never read.